**Claude as a research partner for AI governance policies**

Claude is able to research regulatory requirements and considerations specific to nonprofits. When the user adds knowledge of the organization's mission and values, the two together can produce a comprehensive AI governance policy without hiring expensive consultants. This does not remove the need for legal review: compliance varies significantly by location, so legal counsel should confirm that the policy meets the jurisdiction's requirements before the board adopts it.